**Organization checks fail during Claude Code self-hosted guided setup**

*Q: I ran the self-hosted setup command on a machine that has our API key. The session opened fine, then the organization checks failed. Shouldn't a valid key be enough?*

It isn't enough for this command. `claude self-hosted-runner setup`, the guided setup for a Claude Code self-hosted environment (public beta, Team and Enterprise plans), must run on a machine signed in with an account that holds an Owner role. With only an API key, or with a third-party model provider, the session starts but its organization checks fail, as you saw.

Sign in with an Owner account, then run the setup again:

```bash
claude auth login
claude self-hosted-runner setup
```